**I mix short and long cache durations in my Claude API requests. Can I lump all cache writes together and apply one multiplier?**

The two durations bill differently, so keep them apart. The response breaks them out under `usage.cache_creation`: `ephemeral_5m_input_tokens` counts 5-minute writes at 1.25x the model's input price, and `ephemeral_1h_input_tokens` counts 1-hour writes at 2x. With the Python SDK, guard against an empty `cache_creation` before you read either field:

```python
INPUT_PER_MTOK = 4.00  # Claude Opus 5.5

cache_writes = response.usage.cache_creation
writes_1h = cache_writes.ephemeral_1h_input_tokens if cache_writes else 0
writes_5m = cache_writes.ephemeral_5m_input_tokens if cache_writes else 0
write_cost = (
    writes_1h * INPUT_PER_MTOK * 2.0
    + writes_5m * INPUT_PER_MTOK * 1.25
) / 1_000_000
```

Here `response` is the result of `client.messages.create(...)`, and the input price is the Claude Opus 5.5 list price per million tokens.